**Q: Scheduled deployment went to paused. Nobody paused it. Self-hosted Claude Managed Agents. Cause?**

Your server can do that on its own. In self-hosted Claude Managed Agents, the server pauses a scheduled deployment, which starts sessions on a schedule, when a resource that it relies on is archived or missing. An environment and a vault are typical examples. A blocked MCP server host also triggers the pause.

Look at the scheduled deployment's runs to find the error. The person to act on it is the scheduled deployment's creator, who should fix that error and then unpause it. Both steps are needed to get sessions starting again.